**Separating one add-in session from the rest of the trace data**

A custom OpenTelemetry collector gathers spans from every user turn handled by Office agents. When the deployment authenticates directly with Amazon Bedrock, Google Vertex AI, or a gateway, those spans cannot be grouped by Claude.ai user, because the add-in has no such identity in that mode. To pull out the spans that belong to a single continuous session of the add-in, filter them on the attribute `session.id`.